**We copied the federation issuer config from staging to our production AWS account, and exchanges fail**

*Same role name, same audience, same STS code. What changed?*

Probably the issuer. Each AWS account has its own STS issuer URL, of the form `https://<uuid>.tokens.sts.global.api.aws`. In Workload Identity Federation for the Claude API, that URL must match the `issuer_url` registered on the federation issuer exactly. An `iss` mismatch of this kind is the most common AWS-side cause of a failed exchange on the STS path. Look up production's value under **IAM > Account settings**, in the **Get Token Issuer URL** field, and compare it character by character with what you registered in the Claude Console.